**Asking portfolio questions of a team of agents**

Someone who wants to put portfolio questions to an agent, have that agent send out filing analysts whenever they are needed, and keep what is learned from one run to the next has described the finished state of an Anthropic exercise. In it, a head-of-research agent answers the questions and dispatches the analysts, a memory store gathers the desk's knowledge across runs, and a weekly memo gets written automatically. These are the stated end results of the Research Desk workshop for Claude Managed Agents, in `research-desk/` of anthropics/cwc-workshops.